**SEP-1302 and MCP's existing governance structure**

SEP-1302, created on 2025-08-05, formalized Working Groups and Interest Groups in Model Context Protocol (MCP) governance while aiming for minimal changes to the existing structure. It was designed to introduce no new elections, appointments or other notions of leadership. Community moderators approve the creation of new groups, core maintainers can veto, and maintainership status stays unchanged. The facilitator role is new, but it is self-nominated and therefore adds no governance process. The SEP is Final and preserved as a historical record.